**Q: How much are we paying for long-context requests compared with everything else?**

The Claude API's beta Get Cost By Dimension endpoint, `GET /v1/organizations/analytics/cost`, reports cost by context-window pricing tier. The two tiers are `0-200k` and `200k-1M`. To compare them, use `group_by[]=context_window`, which breaks cost out per tier:

```
GET /v1/organizations/analytics/cost?starting_at=2026-03-01T00:00:00Z&group_by[]=context_window
```

If you care about only one tier, use the `context_windows[]` filter instead. For example, `context_windows[]=200k-1M` restricts the report to the larger tier, and you can then group the result by another dimension such as `model`.